A ski resort's support team forwards a complaint: last night's agent-written snow report mentioned a closed lift as open. The developer wants each log entry from the C# service to carry a link that leads straight to the run in question.

Every Claude Managed Agents (beta) session has a trace that can be viewed on the Claude Platform site, at an address built from the session's ID. After `client.Beta.Sessions.Create` in the Anthropic C# SDK returns `session`, one line prints it:

```csharp
Console.WriteLine($"Trace: https://platform.claude.com/workspaces/default/agents/sessions/{session.ID}");
```

The segment `default` is correct only when the API key is in the Default workspace. The resort's key belongs to another workspace, so the developer replaces `default` with that workspace's ID before logging the link. The rest of the path, `/agents/sessions/` followed by the session ID, stays as written.